**Gem 2.0.0 and its API version**

*Reviewing a pull request that bumps `anthropic` to 2.0.0 in our Ruby service. Does anything change on the API side?*

Yes. Version 2.0.0 of the Anthropic Ruby SDK is the first release to use Claude API version `2026-10-21`, so no earlier release of the gem uses it. Every Claude API request carries an API version, and in this SDK that version is tied to the gem's major version: requests use whichever API version was current when that major version came out. Merging the pull request moves your service's requests onto `2026-10-21`, so review it as an API version migration as well as a library upgrade.